A retired model breaks the next trigger of a Claude Managed Agents (beta) scheduled deployment when the deployment's agent version, its advisor, or an agent that it lists uses that model. The trigger records a deployment run with `error.type: "unknown_error"` and pauses the deployment. Claude Platform on AWS is the exception. There the deployment remains active, and every scheduled trigger records a `session_creation_rejected_error` run until the agent is updated and the deployment is moved to the agent's latest version.